The flexible `to_json` approach for Claude on Amazon Bedrock makes structure changes a matter of editing the prompt. Since `to_json` is a generic tool that accepts any object structure, its schema stays untouched when the desired data changes. To add a field for the number of topics in an article, insert one line into the structure listed in the prompt:

```python
"num_topics": int # Number of topics mentioned
```

No schema modification is needed for the new field.